One company on Rafael's prospect list is an ideal match for his pest control business, yet no name can be found for anyone who works there. Should the row be removed? The lead-finder skill in Anthropic's Small Business plugin says it should stay. When a contact cannot be found, Claude is told to keep the company and mark the contact unknown. The skill's wording is "Do not drop a good-fit company because the name is missing," and its reason is that the business owner may already know them. Rafael therefore sees the company on his list with the contact shown as unknown, and if he happens to know someone there, he can supply the name himself.